**A hand-published skill fix gets superseded on the next apply**

If you publish a quick correction to a skill without going through Terraform, expect the Anthropic Terraform provider to publish over it. The following apply releases the configuration's declared files as a newer version. Beforehand, the plan flags the situation with the text "Skill changed outside Terraform", though it has no way to display the file differences. Applies that change a declared file also create a version. To see which version of the `anthropic_skill` is newest, read `latest_version_id`.